A platform engineer's Claude Code plugin has pieces that run by themselves while Claude uses its tools. He is now writing a shortcut for colleagues and is unsure how it should cooperate with those automatic pieces.

Those pieces are hooks, and the command-development skill in the plugin-dev plugin describes how slash commands coordinate with them. Hooks execute automatically on tool events. A slash command, which is a Markdown prompt file that Claude executes when invoked, can prepare state for the hooks to process. The skill gives the command two further duties: it should document the expected hook behavior, and it should guide Claude on interpreting hook output. So the engineer writes into the command what each hook is expected to do and how Claude should read what the hook produces. For examples of commands that coordinate with hooks, the skill points to `references/plugin-features-reference.md`.